**`models.settings`**

On a self-hosted Claude Managed Agents server, `models.settings` holds changes to the server's built-in model catalog. It is keyed by model ID, has no default, and can be set only in the settings file. Each entry does one of two things: it changes a model that is already in the catalog, or it adds a model. For a model already in the catalog, any field left out of the entry keeps its built-in value, so an entry needs only the fields that differ.